**`BetaManagedAgentsBedrockEventParams` and `BetaManagedAgentsBedrockInputEvent`**

`BetaManagedAgentsBedrockEventParams` is the union type for event parameters that can be sent to a session in the beta Managed Agents API on Amazon Bedrock. `BetaManagedAgentsBedrockInputEvent` is the union of those sendable events as the server returns them. Both have six variants, among them user message, user interrupt and user tool confirmation.

```
BetaManagedAgentsBedrockEventParams =
  BetaManagedAgentsBedrockUserMessageEventParams
  or BetaManagedAgentsUserInterruptEventParams
  or BetaManagedAgentsUserToolConfirmationEventParams
  or 3 more
```